A yoga studio manager has a new timetable to announce. She wants a formatted email and a short text message, has little time to write either, and insists on reading every word before members see it.

With the Brevo plugin from the Claude marketplace, Claude can produce three kinds of content for her: HTML email templates, draft email campaigns and draft SMS campaigns. The listing says these are "saved directly to your Brevo account for you to review before sending." She therefore does not have to copy text out of the chat. She connects her studio's Brevo account to Claude, describes the timetable change, and asks for a template, an email draft and an SMS draft. Then she opens Brevo and checks what Claude saved there before anything is sent to members.